**I typed a follow-up while Claude Code was busy running tools. Does Claude only see it after the whole response is done?**

Usually it sees it sooner. When you press `Enter` on a message while Claude is working, Claude Code queues it. If Claude is in the middle of tool calls, the queued message is handed to Claude once those calls finish, inside the same turn, so it can affect the work already under way. Any messages still waiting when the turn ends are sent automatically, and you don't need to press anything. They go out in the order you typed them. This timing applies to ordinary messages; queued commands and `!` shell commands wait for the end of the turn.